Kwame maintains a weather service for a farming cooperative's assistant. Calls keep arriving without a place, or with temperature units spelled in ways he never planned for, and his only guidance to callers is a wiki page.

A Model Context Protocol (MCP) tool declares its expected input parameters in `inputSchema`, which is a JSON Schema. The schema enables type validation and documents which parameters are required and which are optional:

```json
"inputSchema": {
  "type": "object",
  "properties": {
    "location": {
      "type": "string",
      "description": "City name, address, or coordinates (latitude,longitude)"
    },
    "units": {
      "type": "string",
      "enum": ["metric", "imperial", "kelvin"],
      "description": "Temperature units to use in response",
      "default": "metric"
    }
  },
  "required": ["location"]
}
```

Here `location` is mandatory because it appears in `required`. The `units` parameter is optional, limited to three values, and defaults to `metric`. Clients receive this schema with the tool's other metadata in the `tools/list` response.